**Q: Odd one. My Claude Code skill has `allowed-tools` covering its git commands and works everywhere except one folder, where the injected git command isn't pre-approved. What's special about that folder?**

It probably looks like a bare repository. Claude Code considers a folder bare-looking when it holds a `HEAD` file directly beside `refs` or `commondir`. When the closest repository at or above your working directory looks that way, Claude Code ignores the skill's `allowed-tools` for any Bash command that contains `git`, and for any Bash command that it can't parse.

Outside auto mode, an injected command (the `` !`<command>` `` syntax) whose permission check doesn't return allow aborts the invocation. If you trust that folder, allow the command with `/permissions` in the session.